To stay readable at page width, a plant floor map shows less per machine as the machine count grows. With up to 24 confirmed machines drawn, each displays its name, OEE (overall equipment effectiveness), availability and state word; that mode is called Full. From 25 to 60, Compact mode keeps availability only in the OEE table underneath. More than 60 triggers By area mode. Whichever applies is named in the caption, and the boundaries are starting values meant for tuning against real plants. This is how Claude for Manufacturing's `daily-production-report` skill sets the density of its floor schematic.